**Every week I want to see how sales are trending and whether we did better than last time. Are there shortcuts for that in Windsor.ai for E-commerce?**

The Windsor.ai for E-commerce plugin for Claude has two commands that match those needs. For the trend, `/store-sales` shows orders, revenue and average order value over time across connected stores, together with the best-selling products. For the comparison, `/compare-store-periods` sets this period against the previous one for every connected store. It compares orders, revenue, average order value and units, and it reports what moved most between the two periods.